**Worked example: matching Canopy's queries to its DynamoDB indexes**

The Canopy build plan (`prompts/canopy/BUILD_PLAN.md` in Anthropic's archived `riv2025-long-horizon-coding-agent-demo` repository) stores a JIRA-like project management app in one DynamoDB table. In this single-table design, items are addressed by a composite key made of a partition key (PK) and a sort key (SK):

```
PK: PROJ#{projectId} | ISSUE#{issueId} | SPRINT#{sprintId} | USER#{userId}
SK: METADATA | ISSUE#{issueId} | COMMENT#{commentId} | ACTIVITY#{timestamp}
```

The plan adds three global secondary indexes (GSIs), each offering a different key for querying the same table. Consider four things a Canopy user might do.

*View a project's issues by status.* GSI1 serves queries by project and status. Its PK is `projectId` and its SK is `status#sortOrder`.

*See what one person has been assigned.* GSI2 serves queries by assignee, with `assigneeId` as PK and `updatedAt` as SK.

*List what is in a sprint.* GSI3 serves queries by sprint, with `sprintId` as PK and `sortOrder` as SK.

*Get instant search results.* Here the plan turns to the client. It assigns filtering to server-side DynamoDB queries with GSIs and gives the instant search experience to MiniSearch on the client side. The frontend reaches the backend through a fetch-based API client, with React Query providing caching and optimistic updates.

The table design is also checked by tests. Infrastructure tests in `infrastructure/test/` are required, and one of the listed assertions is that the table has the correct key schema and GSIs. Other assertions cover Lambda runtime, memory and timeout, API Gateway CORS and least-privilege IAM roles, alongside a snapshot test of `cdk synth` output. They run with `cd infrastructure && npm test`.